**Briefing: when the Lovable plugin for Claude Code asks for confirmation**

The Lovable plugin connects Claude Code to Lovable's AI-powered app builder, and it can spend credits, publish apps and change databases. Safety prompts are built into it for these actions.

**The three confirmation points.** The user is asked to confirm:

- before build credits are spent;
- before anything is published to a public URL;
- before any write or schema-altering SQL is executed, meaning SQL that changes data or changes the structure of the database.

**How this bears on database work.** A Lovable project's Cloud Postgres database is managed through the `/lovable:db` command. It can run SQL queries, check the database's status, provision new databases and retrieve connection info. One example of a request for it is "show me all users in my app's database". When the SQL to be run would write data or alter the schema, the confirmation prompt comes first.

**How this bears on skills.** The plugin's marketplace listing states, "Every skill asks before spending credits and before publishing." There are 13 skills. Some produce things: launch pages, research and hiring trackers, a CRM filled with lookalike customers, and a working app made from an idea, a spreadsheet or a Claude Design. Others deal with what is already running, giving plain-language answers from an app's live database, carrying out a workspace security review, or shipping root-cause fixes live.